Priya manages a company Slack workspace where the support team wants terse answers from Claude and the engineering team wants it working with their code tools. She starts listing employees, expecting to fill in preferences for each person.

Claude Tag isn't customized per user. It is customized per scope, and a scope is a channel, a workspace, or the whole organization. Because settings attach to the scope, the same agent can work differently in different channels. Priya can give the support channel one set of instructions and the engineering channel its own access. She does this at `claude.ai/admin-settings/claude-tag`, where each scope has its own page on the **Channels** tab under **Claude's access**. Most controls there need the Owner role or, on the Enterprise plan, the **Claude Tag Admin** permission.